The Claude Pro plan is a paid subscription to Claude that is meant for individual consumers. One person signs up for it through their own Claude account at claude.ai. People who belong to an organization and want to use Claude together with their team are pointed to different offerings, the Team and Enterprise plans, and the Pro sign-up steps are not written for them.